Lifting the spend cap from a Claude Managed Agents session is permanent: once the session budget is gone, that session cannot get one again. Changing the cap is the way to allow more spend while keeping a limit. Clients watching events see a removal as a null `budget` field on `session.updated`, without any dedicated flag. The update that triggers it sends `budget: null`:

```json
{"budget": null}
```